Tomasz, a product engineer, has a goal written on a sticky note: replace the clumsy internal tool his support colleagues use. He has no idea how to turn one line into something a coding assistant could build without constant correction.

The first step of Anthropic's Claude Code, Level 2 workshop addresses this. Anthropic calls it speccing the whole project. Claude Code interviews the participant and turns their goal into a spec. That spec is split into pieces, and each piece carries acceptance criteria, the conditions that say when it is done. Tomasz would bring his goal, answer Claude Code's questions, and come away with a broken-down spec. The later steps of the workshop build on it, since the failing tests are written from that spec.